`TranscriptsExpiryDays` controls how many days pass before a transcript expires in an Enterprise Frontier Safeguards (EFS) bucket. This CloudFormation parameter accepts whole numbers from 1 to 28 and defaults to 28; keep the default unless Anthropic supplies another number. The same count applies to review summaries, unless `ReviewExpiryDays`, the review file lifetime, is shorter. A file that expires turns into a noncurrent version, and that version expires 3 days later.